**"Name taken" right after your own failed attempt**

A law office's tooling script resends a create for its contract-summary plugin after a lost response. The Claude Platform Plugins API answers `409 plugin_name_taken`. The script may have collided with itself, or with somebody else's plugin.

If the error includes `details.plugin_id`, get that plugin and test two things:

1. It is yours: `created_by` is an `api_actor` with your key's `api_key_id`. Compare `release_notes` too if the key is shared or its ID is unknown.
2. Its `created_at` is not earlier than your first attempt. Leave some tolerance, since your clock and the server's can differ.

When both hold, continue with that plugin. If either fails, or `details.plugin_id` is absent, don't adopt anything. Follow the Plugins API's error guidance for `plugin_name_taken` instead.